**My old admin key fails with "Key not restricted to the organization" since we accepted the EFS terms. I assumed existing keys would just pick up access?**

Don't count on that. A Console Admin API key (`sk-ant-admin01-...`) receives its Compliance API scopes at creation and never gains more. For a Claude Console organization linked to a Claude Enterprise parent and using Enterprise Frontier Safeguards (EFS), a key made earlier can fail with "Insufficient scope: Activity Feed" or with the error you're seeing.

Make a fresh Console Admin API key now that the EFS and Enterprise Data Controls terms are accepted, and use it to read your organization's activity. That new key is restricted to your own organization, so the other organizations under the same parent are out of its reach.